`web_search_20260209` and `web_search_20260318` are two `type` values that declare the web search tool in the `tools` array of the Claude Messages API. Either one is paired with the name `web_search`. The versions share eight optional fields: `allowed_callers`, `allowed_domains`, `blocked_domains`, `cache_control`, `defer_loading`, `max_uses`, `strict` and `user_location`. They differ in one field, because `response_inclusion` is available on `web_search_20260318` and absent from `web_search_20260209`.

```json
{
  "type": "web_search_20260209",
  "name": "web_search",
  "max_uses": 5
}
```